**I'm using `events.list()` to figure out which custom tool approvals went through in a Claude Managed Agents session. Can I just filter for confirmation events?**

Filtering by event type isn't enough. A `user.tool_confirmation` is the event your client sends to approve or deny a call whose `evaluated_permission` is `ask`, and in `events.list()` output it counts only when it has a `processed_at`. Treat one without that field as no confirmation at all. This matters because sending a confirmation can return 200 even when an interrupt has already closed the call, so having sent one doesn't prove that the call should run. Add a `processed_at` check to your filter before you execute the tool.